**I'm building a settings screen where people type a dollar limit for a Claude Managed Agents session. Can I pass their number straight through?**

Convert it first. The `budget` field of a CreateSession request counts cents: `amount` is an integer string in minor units, so `"500"` means $5 and `"2500"` means $25. Someone who types 25 needs this:

```json
"budget": {
  "type": "limit",
  "max_list_cost": { "amount": "2500", "currency": "USD" }
}
```

Passing `"25"` unchanged would set a limit of 25 cents. The budget is a hard cap on the session's list-priced spend, and `USD` is the only currency. Collect the limit before creating the session, because a session update can change or remove a budget but never add one. Managed Agents is in beta (header `managed-agents-2026-04-01`).